`/goal` check-ins in Claude Code, available from v2.1.234, prompt Claude to review background work that is keeping a goal waiting, and they become less frequent over time. Each wait after the first check-in is double the one before, capped at four times the first interval. Under the default first interval of 30 minutes, the second check-in follows the first by 1 hour, and later ones come every 2 hours. Before v2.1.239, this backoff covered only check-ins delivered while the session was idle.